Developers looking for an endpoint that reads or writes an agent's working directory in self-hosted Claude Managed Agents won't find one, because that directory isn't served by any API. File transfer instead follows the kind of infrastructure behind the sandbox. The agent's files themselves sit in the sandbox's working directory, and on both Kubernetes and Docker Compose deployments its path is `/workspace`.